An exception fills the error log of a PHP chess-coaching site, although the request to Claude itself went through. The stack trace points at the line that prints the coaching tip:

```php
echo $message->content[0]->text;
```

In the Anthropic PHP SDK, `$message->content` is an array of polymorphic blocks, meaning its elements can be of different classes: `TextBlock`, `ToolUseBlock` or `ThinkingBlock`. Reading `->text` on `content[0]` throws when the first block is not a `TextBlock`. Extended thinking is one cause, since a `ThinkingBlock` then comes ahead of the text. On Claude Opus 5.6, Claude Sonnet 5.6 and Claude Opus 5.5 thinking is always on.

Checking each block's type before reading it removes the exception:

```php
foreach ($message->content as $block) {
    if ($block->type === 'text') {
        echo $block->text;
    }
}
```